Merges to the main branch at an accounting firm automatically ship the newest build of a bookkeeping plugin to Claude Enterprise. Today three merges in a row went red at the last step, although the plugin's files pass every local check. Each log ends with `400` and `cmek_key_network_blocked`.

The pipeline publishes through two Plugins API calls:

```
POST /v1/organizations/plugins
POST /v1/organizations/plugins/{plugin_id}/versions
```

The first uploads a new plugin and the second uploads a new version. The firm uses a customer-managed encryption key, which encrypts each version's files. While that key is unavailable, both calls are blocked with `400` and either `cmek_key_disabled` or `cmek_key_network_blocked`, and they can also return `503`.

Editing the plugin will not help, because the cause is the key. Restoring the key removes the block, and the developer can then rerun the failed publish step.